After inheriting a dozen scripts from a colleague who left, a data analyst at a logistics firm needs to find out which of them will stop working this autumn. He knows that some call Anthropic's models, but the code names them by identifier strings rather than by product names.

The string to look for is the model ID, the identifier by which an application selects a model on the Claude API. For Claude Sonnet 4.5 it is:

```
claude-sonnet-4-5-20250929
```

Anthropic's deprecation notice of September 30, 2026 gave this ID and said that the model retires on the Claude API on November 30, 2026, and that applications still calling it need to change before then to keep working. Searching the scripts and their configuration files for `claude-sonnet-4-5-20250929` shows him which ones use that ID, and each match is a call he has to change before November 30, 2026.